**Q: I think Slack and Google Drive work with the Brand Voice plugin without installing an MCP connector. Have I got that right?**

Yes. Tribe AI's Brand Voice plugin treats Google Drive and Slack as native Claude integrations, so no MCP connector install is needed. One condition applies: they become available as tools when the user connects them in Claude Desktop or Cowork. In the plugin, Google Drive is used for shared brand documents, style guides, marketing materials, and Google Docs and Slides. Slack is used for brand discussions, channel searches, pinned brand guidelines and informal voice patterns. Other platforms in the plugin, such as Notion, Box and Gong, are reached through MCP connectors.